**My Claude Code diffs have new line backgrounds, but the highlighted words inside changed lines now clash. What did I miss?**

Word highlights have separate tokens. In a Claude Code custom theme, `diffAdded` and `diffRemoved` set only the background of added and removed lines in file edits and reviews. The word-level highlight inside an added line comes from `diffAddedWord`, and the one inside a removed line comes from `diffRemovedWord`. Since tokens you don't list keep the base preset's values, yours are still the preset's colors. Set all four under `overrides` in your file in `~/.claude/themes/`:

```json
{
  "base": "dark",
  "overrides": {
    "diffAdded": "#14532d",
    "diffRemoved": "#7f1d1d",
    "diffAddedWord": "#16a34a",
    "diffRemovedWord": "#dc2626"
  }
}
```